An assistant message from the Claude API can hold multiple blocks. One common combination in tool use is a TextBlock, which carries explanatory text, paired with a ToolUseBlock, which requests a tool call. The Python reminder example in the Claude Academy course "Building with the Claude API" shows this pairing in its assistant messages, where Claude's explanation and its request for a tool such as `add_duration_to_datetime` or `set_reminder` arrive together in the same message.